Members of an astronomy club sometimes add a whole night's observations to a running Claude chat, jumping a conversation from 15 blocks to 35. The developer wants the earlier history reused even after such jumps.

In Claude prompt caching on the Messages API, each `cache_control` breakpoint opens its own 20-block lookback window. The breakpoint on block 35 reaches back only to block 16. Adding `"cache_control": { "type": "ephemeral" }` to block 15 starts a second window, which finds the entry that the previous request wrote at block 15.

One limitation matters: a lookback finds only entries that earlier requests already wrote. A new breakpoint with no prior write inside its window reads nothing. The developer should therefore add the second breakpoint near that position from the start, so a write accumulates there before it is needed. A prompt allows up to 4 breakpoints.